# Design Note: Why MCP Added a Freshness Hint

SEP-2549, "TTL for List Results", is a Standards Track proposal for the Model Context Protocol (MCP) by Caitie McCaffrey, created on 2026-04-09. It added a time-to-live (TTL), a server-supplied period for which a response may be treated as fresh. When it was written, clients relied on server push notifications to learn that tools, prompts or resources had changed. Four considerations motivated the design.

**Transport.** On HTTP-based transports, notifications depend on long-lived SSE streams, which many clients and servers find hard to support. The aim was to turn those streams into an optional optimization and have the protocol work in their absence.

**Implementation cost.** Notifications require subscription and delivery infrastructure on both the client and the server. Many simple servers have feature lists that change rarely or never, yet they still had to support that machinery if they wanted clients to stay current.

**Missing information.** A notification says that something changed. It reveals nothing about how stable a list is. A server whose tool list changes once a day and a server whose list changes every second look identical to the client, since each simply sends notifications when changes occur. A TTL supplies the explicit freshness hint that was lacking.

**Precedent.** HTTP's `Cache-Control: max-age` and DNS TTLs are established, well-understood ways to reduce needless refetches, and MCP adopts the same pattern.

The proposal's status is Final, so its text is preserved as accepted and does not track subsequent protocol changes. The current MCP specification and its changelog hold the authoritative requirements.